**Scope of Anthropic's content moderation guide**

Anthropic's content moderation guide explains how Claude can moderate content inside a digital application. Its subject is user-generated content, meaning the material that an application's users post, such as comments on a social media platform. It treats moderation as a critical part of keeping an application safe, respectful and productive. The guide does not cover moderating users' interactions with Claude itself. That separate topic belongs to Anthropic's guidance titled "Mitigate jailbreaks and prompt injections."